**Q: Our org set a custom retention period for Claude. I assume the Excel add-in follows it?**

It doesn't. Claude for Excel does not inherit custom data retention settings that your organization might have set.

Its own rule is that inputs and outputs are deleted on the backend within 30 days of receipt or generation. Exceptions exist, and they are outlined in the privacy article "How long do you store my organization's data?" In addition, data is cached for a number of hours after deletion, so that users can access context in recently closed workbooks.

Chat history is a separate matter: the add-in stores it locally in your browser, and you can clear it from Settings at any time.